**What counts against Claude's context limit? Just messages?**

Everything in a Claude API request counts toward the context window, which is the total text the model can reference when generating a response. On the input side, that covers:

- the system prompt
- every message in `messages`, including tool results, images, and documents
- your tool definitions

The output counts as well. Whatever Claude generates for the turn takes up space in the window, and that includes its extended thinking. So a request with a one-line user message can still be large if it carries a long system prompt, many tool definitions, or a bulky tool result from an earlier step. Budget for all of these together with the response.